**Q: What does Claude for M365 do when browser storage fills up? Same on Mac?**

It differs by platform. When the browser profile runs out of storage quota, Claude for M365 generally deletes the oldest conversations to make room.

In Office on macOS and in Safari, no conversations are deleted this way. A conversation that no longer fits stops being saved instead, and the messages after its last save are not kept. So in those two environments a full quota costs you the latest messages of the conversation that outgrew the space, while elsewhere it costs you your oldest conversations.